A home-renovation planning assistant allows five expert consults per chat. When the fifth is spent, the developer's code rewrites the entire history to scrub out past advice, and a simpler method would be welcome.

For the Claude API advisor tool (`advisor_20260301`, beta), where an executor model consults a stronger advisor model, a conversation-level budget is enforced client-side. Count advisor calls in your application. Once the count reaches the cap, send later Messages API requests without the advisor tool in `tools`. The scrubbing code can go, because `advisor_tool_result` blocks do not need to be stripped from the message history.

One error needs handling. If your requests send earlier thinking blocks back, removing the tool can return a 400 error. Set `prefix_mismatch_behavior` to `"drop_block"` to avoid it.